**Q: I'm browsing Anthropic's knowledge-work-plugins repo. Is there anything in there about building a bot that sits in Zoom calls?**

A: Yes. The Zoom plugin, a partner-built Claude plugin in the GitHub repository anthropics/knowledge-work-plugins, includes a guide titled "Meeting SDK Bot (Linux)". It sits under the plugin's meeting-sdk skill, at `partner-built/zoom-plugin/skills/meeting-sdk/linux/meeting-sdk-bot.md`. The guide explains how to build resilient bots that join Zoom meetings as visible participants using the Zoom Meeting SDK. It covers the architecture, the choice of recording mode, the prerequisites and the retry configuration. The plugin as a whole is meant for planning, building and debugging Zoom integrations.